**Same browser agent in two languages: is the `tools` line identical?**

*We maintain a Python and a TypeScript version of one browser agent, and both call the Messages API by hand. I assumed both just put the driver object in `tools`.*

That holds for only one of them. With the beta browser toolset, the Anthropic Python SDK takes the driver object itself, while the TypeScript SDK needs the result of `toJSON()`. Here `browser` is an instance of your `BetaAbstractBrowserToolset20260801` subclass.

```python
response = client.beta.messages.create(
    model="claude-opus-5-6",
    max_tokens=1024,
    tools=[browser],
    messages=messages,
)
```

```typescript
const response = await client.beta.messages.create({
  model: "claude-opus-5-6",
  max_tokens: 1024,
  tools: [browser.toJSON()],
  messages
});
```

Both forms are for a loop that you write yourself, without the SDK's tool runner.